The `org:admin` scope, when carried by a token, lets that token manage a Claude Console organization as a whole. Such a token is short-lived, and it acts as either a person or a service account. It suits someone working at a terminal, and it equally suits an automated job on a platform that has an identity provider. If `org:admin` is the token's sole scope, the token can't be used to call Claude.